**AWS-only causes of `cmek_key_disabled`**

`cmek_key_disabled`, the 400 error for a refused call to a customer-managed encryption key (CMEK), has four causes to check in order, and the last two exist only on AWS KMS. After ruling out a disabled key and removed access for Anthropic, check cause three: the key policy lists workspaces but not this one. Cause four comes last: an IP condition blocks Anthropic's outbound IP addresses.